**Q: I use Claude in the browser all day and keep pasting contract text back and forth from Word. Is there a way to get Claude inside Word itself? And is it still some beta thing for big companies only?**

Yes, there is. Claude for Word is an add-in for Microsoft Word that brings Claude into the application, so it becomes part of your document workflow. You can ask about the document, edit passages, review redlines, handle comments, and fill templates from within Word.

It is neither a beta nor limited to large organizations. Claude for Word is generally available, and four plans include it: Pro, Max, Team, and Enterprise.